To find out what prompts a Model Context Protocol (MCP) server has defined, a Python client asks its session and reads one field from the reply. The session call produces a result object, and the list of prompts sits in `result.prompts`. Wrapping those two steps in an async client method gives `list_prompts`, which shares its name with the session method it calls.

```python
async def list_prompts(self) -> list[types.Prompt]:
    result = await self.session().list_prompts()
    return result.prompts
```